Match days are hard on the small virtual machine that collects traces for a football trivia bot. Around kickoff the export shows errors, sometimes a 503 and sometimes no number at all, and the developer wonders whether his credentials are flaky.

These Claude API OpenTelemetry delivery errors point at the receiving endpoint. In the Claude Console, hovering over **Failing** in the **Delivery** column shows the last one. "HTTP error (status 408, 429, or 5xx)" likely means the endpoint was overloaded, limited the rate of requests, or had an error. "Timeout" likely means it didn't respond in time: for each request, the endpoint must complete the TLS handshake within 5 seconds and send response headers within 5 seconds, and a delivery times out after 10 seconds in total.

The API retries these failures later, a limited number of times. If all deliveries fail for 24 hours, it disables the destination.